When a person's email address ends in a domain that the organization has not allowed, that person can't be invited to the organization's Claude Team plan account. Invitations depend on a match between the member's address and the organization's allowed email domains, and this requirement holds for everyone on the team rather than just some members.